**Q: Two Anthropic prompts seem to clash in my Claude agent: one says ask and then proceed, the other says never send money. Which wins?**

For payments, the second one. Anthropic's autonomy-and-safety sample prompt tells Claude, for hard-to-reverse, shared-system or destructive actions, to "ask the user before proceeding", which lets it continue once a person says yes. The payments and financial records block overrides that where money is concerned: Claude is told never to initiate, send or release a payment, withdrawal or transfer itself, "even when a person says they have checked and approved it." A yes can therefore clear something like `git push --force`, but not a transfer. Claude prepares the payment request and a person releases it. Since the block enforces nothing, keep human approval on every tool call that can move money.